**First time using tools with Claude. I've run the `view` command from the text editor tool and have the file text in a variable. Do I start a fresh conversation with it pasted in?**

Keep the same conversation going. After running `view`, you continue the exchange by adding a new message with the role `user`. Inside that message, you place a `tool_result` content block, which is the block that carries a tool's output back to Claude.

The output is the file's contents if Claude viewed a file, or the listing if it viewed a directory. If your tool configuration sets `max_characters` (available with `text_editor_20250728` and later), truncate the file contents to that length before sending them.